**Enforcement on Claude Fable 5.2, Claude Mythos 5.2, the 5.6 models and Claude Mythos 5.1**

The preserved-thinking check requires each replayed `thinking` block to match the `system` prompt, `tools` and earlier messages that produced it. On Claude Fable 5.2, Claude Mythos 5.2 and the 5.6 models it is enforced for every account, and those models have no record-only mode. On Claude Mythos 5.1 it is enforced by default. When the check is enforced, the default result of a mismatch is a 400 error.